**The `anthropic-media-erasure` policy in the EFS Terraform file**

`anthropic-media-erasure` is the IAM policy of the media-erasure role in the Amazon S3 Terraform setup file for a customer-held bucket under Enterprise Frontier Safeguards (EFS) on Claude Platform. It has two statements. `ListMediaVersions` allows `s3:ListBucketVersions`, and `HardDeleteMediaVersions` allows `s3:DeleteObjectVersion`. Both are confined to `media/*` and `safeguards-data/media/*`. The policy contains no KMS statement at all.

```hcl
{
  Sid      = "HardDeleteMediaVersions"
  Effect   = "Allow"
  Action   = "s3:DeleteObjectVersion"
  Resource = ["${local.bucket_arn}/media/*", "${local.bucket_arn}/safeguards-data/media/*"]
},
```